**What's "fallback credit" on the Claude API, and does it apply by itself?**

You have to redeem it. Fallback credit matters when you write your own retry after a refusal, meaning your code sees `stop_reason` set to `refusal` and resends the request to another model. Redeeming the credit lets you avoid paying for a second cache write on that retry. It's part of the trade-off of the do-it-yourself approach: you get custom logic, and in return both the retry code and the redemption are your job.

One setting changes the picture. If Resumable Messages is turned on, a refusal can return a token to resume on another model, and that token takes the place of the fallback credit token.